A technical writer is assembling a timeline of Model Context Protocol (MCP) community groups for a conference talk. For the group that handles security topics she has found two dates, one in June and one in August 2026, and she is unsure which marks the first charter.

The June date is the one she needs. The initial charter of the MCP Security Interest Group was dated 2026-06-13. The later date, 2026-08-26, marked a revision: the group was restructured as a routing group, and a monthly agenda-driven call and a digest replaced its biweekly office hours. Her slide can therefore show "2026-06-13: initial charter" as the first entry and the restructuring as the second. For a one-line description, the group is an Interest Group that acts as the first stop for MCP-specific security topics.